**Number keys no longer select a theme or output style in Claude Code**

Pressing a digit does not choose a theme or an output style as of Claude Code 2.1.286 (September 30, 2026). That removal came with two layout changes. Themes were placed in a list that scrolls to stay within the terminal, so the preview remains on screen, and the list of styles opened with the style in use selected, not Default. The screens concerned are the theme picker and the output style picker.